Claude for Foundation Models, the beta Swift package for Apple's OS 27 betas, has a public surface made of Apple's Foundation Models provider conformance plus four configuration types that reach it: `ClaudeLanguageModel`, `ClaudeModel`, `AuthMode` and `ClaudeServerTool`. `ClaudeLanguageModel` is the entry point that an app passes to `LanguageModelSession`, and model identifiers such as `.sonnet5` are `ClaudeModel` values.

```swift
let model = ClaudeLanguageModel(
  name: .sonnet5,
  auth: .appAttest(clientID: "clid_..."),
  serverTools: [.webSearch(maxUses: 5), .codeExecution]
)
let session = LanguageModelSession(model: model)
```